Hannah manages cloud infrastructure for a travel booking company that keeps keys in more than one cloud service. She passes one of those keys to a Claude API endpoint, and it is turned away even though she copied the ID correctly. Which kind of key does the endpoint want?

Her response is HTTP 400 with the error code `external_key_provider_mismatch`. In the Claude API beta reference, this means the External Key she supplied is held by a key management service that this endpoint does not take. The ID is not the issue here. A missing or inactive key returns `external_key_not_found` instead.

The error message answers her question directly: it names the field and the service that the endpoint takes. The `details` field is a `BetaExternalKeyProviderMismatchErrorDetails` object with `error_code: "external_key_provider_mismatch"`.